The ADLC plugin, whose full name is Agentforce Agent Development Life Cycle, handles .agent files. Its listing in the Claude marketplace names six activities, in this order: author, discover, scaffold, deploy, test, and optimize. All six apply to the same object, the .agent file, which is the only file type that the plugin's one-line description mentions.